**Briefing: When Claude for Manufacturing Runs Onboarding, and How a Run Starts**

*Subject.* The `onboarding` skill of the Claude for Manufacturing plugin (repository `anthropics/claude-plugins-official`).

*Triggers.* The skill is meant for a plant's first session, and also for later moments when a user says something that touches configuration. Its listed phrases fall into a few groups:

- Starting out: "set us up," "get started," "configure the plugin"
- Systems and material: "which of our systems can you reach," "here are our documents"
- Changes at the plant: "our shifts changed," "we added a plant," "update our labour rate," "change our margin," "reconfigure"

*Why changes route here.* No skill in the plugin hard-codes a configurable value. All such values have their home in onboarding, and its output is read by nine other skills, so a new labour rate or margin is a job for this skill.

*Opening move.* Claude is told to locate the plant setup first. It runs the following command from the task's own folder and never uses `cd` to move into the plugin:

```
python3 -I <this skill's folder>/../../shared/scripts/plant_setup.py find
```

Claude then carries out the `setup_page_first` step, and reads any existing profile at `profile_path` and any rates at `rates_path`. A reconfigure takes those existing files as its starting point.

*Incomplete answers.* Missing information does not halt the run. Any group of questions may be deferred; a deferred group is added to the gaps list together with the names of the skills it limits, and setup still finishes.